**My September total includes October 1. I only passed `starting_at=2026-09-01T00:00:00Z`, so why the extra day?**

The default end isn't tied to calendar months. When you omit `ending_at`, the beta Usage and Cost Analytics API stops 31 days after `starting_at` or at the current time, whichever is earlier. September has 30 days, so a query run later in October ends at `2026-10-02T00:00:00Z` and takes in October 1. Send `ending_at=2026-10-01T00:00:00Z` to cover only September, since the end is exclusive.

Thirty-one days is also the most that one request can span. A request that groups by claude.ai project or project tag follows its own limits on the range, the time bucket, and `ending_at`.